**Worked example: auditing brand assets in Claude Cowork**

A designer has a large folder of image exports and wants to know which files break the company's brand guidelines. This example follows the job through Claude Cowork with Claude Opus 5.5.

*Setup.* It is the designer's first task in Cowork, so three steps come before anything else. She opens Claude, runs the guided setup, and points Cowork at where the work lives.

*Inputs.* The audit needs two things. She points Claude at the assets folder, which holds the images to check, and at the brand guidelines, which define what counts as correct.

*The brief.* Her instruction is short: "Audit the images in my assets folder against our brand guidelines and list the violations."

*The handoff.* Cowork is built so that a person briefs Claude, steps away, and comes back to results ready for review. The designer leaves the task with Claude, and she can steer it from anywhere.

*What the model does.* In Cowork, Claude Opus 5.5 can read a large folder of image exports at high resolution. It can spot three kinds of problems in them:

- colors that are off-brand
- logos that are outdated
- legal copy that is missing

*The result.* The designer returns to a categorized list of violations, and every violation on it carries a confidence rating. She reads through the list and the ratings as her review of the audit.